**A colleague says that setting up EFS on Google Cloud also brings our Claude requests there under Access Transparency. True?**

Your colleague is mistaken for the Google-managed offering. Access Transparency doesn't cover requests to Claude Models on Google Cloud (Google managed). What Enterprise Frontier Safeguards (EFS, in beta) does on Google Cloud's Agent Platform is keep encrypted copies of the prompts and responses it covers in Cloud Storage buckets in your Google Cloud project. The Access Transparency exclusion is a stated limit for those requests, so plan your EFS setup without counting on that coverage.